**Four misconceptions about defaults and silent behavior in the Claude API**

**"No `thinking` parameter means no thinking."** That described Opus 4.8 and Opus 4.7. With Claude Opus 5, Claude Opus 5.5, Claude Opus 5.6 and Claude Sonnet 5.6, a `client.messages.create` call in the TypeScript SDK that omits the parameter behaves the same as one that sends `thinking: { type: "adaptive" }`.

**"On Claude Opus 5, thinking and effort are independent switches."** They interact. Effort is the level set in `output_config.effort`. Claude Opus 5 accepts `thinking: { type: "disabled" }` only while effort is `high` or below, and the request fails with a 400 once effort is `xhigh` or `max`. These fields form a valid pair for that model:

```typescript
thinking: { type: "disabled" },
output_config: { effort: "medium" },
```

**"Setting `cache_control` proves that prompt caching works."** The evidence is in the response. Check the count of tokens served from the cache:

```typescript
console.log(response.usage.cache_read_input_tokens);
```

If it stays at zero over repeated requests built on an identical prefix, a silent invalidator is defeating the cache. The term covers anything that changes the prefix without drawing attention.

**"Only edits to the wording can invalidate the cache."** Caching is a prefix match, and any byte change invalidates what follows. A system prompt template that interpolates `Date.now()` or a UUID differs on each call even though nobody rewrote it. Key ordering that is not deterministic has the same effect, and so does a tool set that varies from one request to the next.